**Q: I'm new to tmux. I set up a Claude Code hook that should ping my desktop, and someone told me tmux is swallowing it. What exactly do I change?**

Turn on passthrough in your tmux configuration. Claude Code hooks send desktop notifications as OSC escape sequences through the `terminalSequence` JSON field, and in tmux 3.3 or later those sequences need the `allow-passthrough` option to reach your terminal application. Add this line to `~/.tmux.conf`:

```text
set -g allow-passthrough on
```

Then reload the file from a shell:

```bash
tmux source-file ~/.tmux.conf
```

With the value `on`, only panes that tmux is showing can send sequences. The setting applies to every program in those panes, not just Claude Code.